**Q: I thought calling `tasks/result` early on an MCP task would give me partial output, and that I'd only get one shot at the final result. True?**

Neither holds under SEP-1686 (Tasks), the Model Context Protocol proposal created 2025-10-20. Receivers, the parties executing the task, MUST return results from `tasks/result` only when the task status is `completed`, and MUST return an error for a task in any other status, including `working` or `failed`. Poll with `tasks/get` until the status is `completed`, then fetch. Retrieval is repeatable: requestors MAY call `tasks/result` multiple times for the same task while it remains available. These rules belong to the experimental tasks feature in the `2025-11-25` specification, of which SEP-1686 is a historical record; the current specification is authoritative.